A script that needs usage and estimated cost across a Claude for Government tenant's organizations gained a way to get them from the Analytics API, summed into a single total or split by organization. Because the required setting started out off, it had to be turned on first. Release 2026.12.16.1 introduced the credentials for this in beta as tenant usage keys, along with the setting named **Tenant usage keys**.